**`stop_reason` and `tool_result` drive the loop (Claude API, Python SDK)**

`response.stop_reason` decides whether an agent with thinking keeps going: `"tool_use"` means that Claude awaits results, and any other value ends the loop. Each response is stored unchanged first. `SYSTEM`, `get_record` and `RECORDS` are the system prompt, tool definition and lookup data.

```python
while True:
    response = client.messages.create(
        model="claude-opus-5-6",
        max_tokens=16000,
        thinking={"type": "adaptive", "display": "summarized"},
        system=SYSTEM,
        tools=[get_record],
        messages=messages,
    )
    messages.append({"role": "assistant", "content": response.content})
    if response.stop_reason != "tool_use":
        break
    results = [
        {
            "type": "tool_result",
            "tool_use_id": block.id,
            "content": RECORDS.get(str(block.input["id"]), "Not found"),
        }
        for block in response.content
        if block.type == "tool_use"
    ]
    messages.append({"role": "user", "content": results})
```